"Building effective human-agent teams," published by Anthropic on June 24, 2026, concludes that none of its patterns are new, at least not for humans. A strong north star (an ambitious guiding goal), clear roles, strong documentation, a shared bar for quality and room to learn from mistakes are healthy team habits known for decades, and agents make it even more important not to skip them. For readers who want to start building multiplayer agents, which are AI models that work with many humans at the same time, the article points to agent teams in Claude Code or to Claude Tag.